Decode the JWT that Anthropic presents on behalf of an agent in Claude Managed Agents and you should find `oauth-wag+jwt` in its `typ` header. Any other value means that the type check fails and your authorization server issues no token. The JWT lives only briefly and names the agent together with its organization. It follows a format based on an IETF-hosted draft specification with the same name as the token itself: the workload authorization grant, which is a beta feature available by request.